**Decision guide: which Compliance API activity type answers the question?**

The feed at `GET /v1/compliance/activities` can be filtered with `activity_types[]`. Pick the type from the question being asked.

**"Who turned this skill on or off?"** Use `claude_skill_enabled` and `claude_skill_disabled`. Each records a user enabling or disabling a skill for their own account, and identifies the skill through optional `skill_id` and `skill_name` fields. These two types cannot tell you the skill's version, its owner or whether it is personal, because they have no `skill_version`, `owner_user_id` or `scope`.

**"What if that skill works as a plugin?"** Switch families. The feed logs `claude_plugin_enabled` and `claude_plugin_disabled` in place of the skill types. The same substitution applies to creation (`claude_plugin_created`), deletion (`claude_plugin_deleted`) and finished security scans (`claude_plugin_security_scan_completed`). When you don't know whether a skill works as a plugin, request both families:

```
GET /v1/compliance/activities?activity_types[]=claude_skill_disabled&activity_types[]=claude_plugin_disabled
```

**"When was Slack disconnected from our organization for Claude in Slack?"** Use `slack_workspace_claim_revoked`, returned as a `SlackWorkspaceClaimRevoked` object. It covers the disconnection of either a Slack workspace or an Enterprise Grid organization.

**"Was it one workspace or the whole Grid?"** Look at `scope` on that record. The value `workspace` means that the required `slack_team_id` is a Slack team id and one workspace was affected. The value `enterprise_grid` means that `slack_team_id` is an Enterprise Grid org id and every workspace in that Grid organization was affected. Do not infer the answer from the first letter of the id, since some legacy workspaces have E-prefixed team ids. `scope` is optional and nullable, so handle its absence without falling back on the prefix.